**Escaping and newlines in tool parameters**

A tool that compares strings exactly deserves a check after a move from Claude Opus 4.1 to Claude Opus 5.6, because newlines at the start and end of string parameters are now kept. Separately, whether you come from Claude Opus 4.1 or 4.5, forward slashes and Unicode characters may be escaped in another way by Claude Opus 5.6. Handle the escaping by using a standard JSON parser on the tool call's `input` field, named `Input` in C# and Go.